A survey-analysis product stores every bulk Claude job in a database table. Inserting the reply from an aborted job fails, because the columns for finish time and download link are required.

Those columns have to accept nulls. An example response from the cancel endpoint of the Message Batches API shows why:

```json
{
  "id": "msgbatch_013Zva2CMHLNnXjNJJKqJ2EF",
  "type": "message_batch",
  "processing_status": "canceling",
  "request_counts": {
    "processing": 2,
    "succeeded": 0,
    "errored": 0,
    "canceled": 0,
    "expired": 0
  },
  "ended_at": null,
  "created_at": "2024-09-24T18:37:24.100435Z",
  "expires_at": "2024-09-25T18:37:24.100435Z",
  "cancel_initiated_at": "2024-09-24T18:39:03.114875Z",
  "results_url": null
}
```

Nine fields appear at the top level. `cancel_initiated_at`, `created_at` and `expires_at` carry timestamps, whereas `ended_at` and `results_url` are both `null`, as the batch is still `canceling`. The product can save this row, poll until `processing_status` is `ended`, and update the record then.